**Q: Our CFO wants short summaries and our engineers want all the detail. Do I have to build two separate agents with the Claude Agent SDK?**

No, one agent can serve both groups. The Claude Agent SDK has output styles, which let the same agent write differently for different audiences, such as people with different levels of expertise or different priorities. Each style is defined in its own markdown file, kept in the `.claude/output-styles/` folder of the agent's working directory.

The Claude Cookbook's chief of staff agent, written in Python, does this with an `executive` style and a `technical` style. You pick a style through the `settings` option of `ClaudeAgentOptions`, and you must also pass `setting_sources=["project"]` so that the SDK loads the style files.